Two questions about plugins in Claude Enterprise lead to two different APIs. To learn how often members use a plugin or a skill, an administrator turns to the usage reporting in the Analytics APIs. To learn when a version was stored or when the served version changed, the administrator looks at events emitted by the Plugins API, for example `claude_plugin_version_created`. Those events are queried on the organization's Compliance API Activity Feed.